Designing a warehouse table for a publisher's reporting system, a data engineer needs to know what a Claude event looks like before she picks columns for who acted, when, and on what.

The Compliance API Activity Feed (`GET /v1/compliance/activities`) answers with a JSON object of four fields: `data`, an array of `Activity` records, plus `has_more`, `first_id`, and `last_id`. This example record has `type` `claude_chat_created`:

```json
{
  "id": "activity_01DeFgHjKmNpQrStUvWxYzAb",
  "created_at": "2026-04-10T08:09:10Z",
  "organization_id": "org_01Wv6QeBcDfGhJkLmNpQrSt8",
  "organization_uuid": "abcdef01-2345-6789-abcd-ef0123456789",
  "actor": {
    "type": "user_actor",
    "email_address": "user@example.com",
    "user_id": "user_01TuVwXyZaBcDeFgH2JkLmN4",
    "ip_address": "192.0.2.34",
    "user_agent": "Mozilla/5.0..."
  },
  "type": "claude_chat_created",
  "claude_chat_id": "claude_chat_01CdEfGhJkMnPqRsTuVwXyZa",
  "claude_project_id": "claude_proj_01KGp4eZNug9ri4kE35RSppq"
}
```

For such a record, the nested `actor` of `type` `user_actor` says who acted, through `email_address`, `user_id`, `ip_address`, and `user_agent`. The time is in `created_at`, and `claude_chat_id` and `claude_project_id` identify the chat and project. `organization_id` and `organization_uuid` identify the organization.